`BetaStopDetailsResumption` in the Claude API's beta Messages API is either `BetaResumptionAvailable`, meaning the stop has a token, or `BetaResumptionUnavailable`, meaning the stop has no token. The unavailable object has `type: "unavailable"`. Refusal stops have a separate union, `BetaRefusalStopDetailsResumption`, which is either `BetaResumptionAvailableOnOtherModel` or `BetaResumptionUnavailable`.

```
BetaStopDetailsResumption = BetaResumptionAvailable or BetaResumptionUnavailable
BetaRefusalStopDetailsResumption = BetaResumptionAvailableOnOtherModel or BetaResumptionUnavailable
```